**Q: Got a 429 from Zoom. Which header tells me when to try again?**

It depends on which limit you hit. According to the rate-limits reference in the Zoom Plugin, a partner-built Claude plugin in Anthropic's knowledge-work-plugins repository, the HTTP 429 Too Many Requests response for a per-second or per-minute limit carries `X-RateLimit-Reset`, a Unix timestamp of when the limit resets:

```
X-RateLimit-Reset: 1705312800
```

For a daily limit, the response carries `Retry-After`, an ISO8601 datetime of when the request can be retried:

```
Retry-After: 2025-01-20T00:00:00Z
```

The two headers use different formats, so they need different parsing. In the reference's examples, the per-second response also has `X-RateLimit-Type: QPS`, and the daily one has `X-RateLimit-Type: Daily-limit`.